"Which token would each of these even send?" An architect at a cruise line is drawing up an excursion-recommendation system. Parts run on AWS, parts on Azure, and one cluster sits in the company's own data center. None of them should hold a permanent Claude API key.

Workload Identity Federation exchanges a JWT signed by the workload's identity provider for a short-lived Anthropic access token, and some platforms offer a choice of JWT. On AWS, a workload can use an STS web identity token or an EKS projected service-account token. On Microsoft Entra ID, it can use Managed Identity through the Azure Instance Metadata Service (IMDS), or Entra Workload ID on AKS. The data-center cluster falls under self-managed and on-premise Kubernetes, which uses projected service-account tokens. AWS, Microsoft Entra ID and Kubernetes each have a tile in the Claude Console's **Connect workload** wizard.